To act on started, ended and participant events for chosen meetings only, a webhook handler filters by meeting ID, since Zoom posts events for all meetings to it. The Zoom plugin for Claude shows that handler as `POST /webhooks/zoom`. The IDs come from two earlier steps: fetching details (topic, `join_url`, host and so on) with `GET /meetings/{meetingId}`, then storing the ID. The plugin's example keeps IDs in a set, with a comment to use Redis or a database in production:

```javascript
const trackedMeetings = new Set();

trackedMeetings.add(String(meeting.id));
```

Together these three steps form the runtime phase of the plugin's REST API + Webhooks pattern.